**Why `"error"` mode stays quiet when Claude Opus 5 receives Claude Fable 5.1 reasoning**

A developer sets `prefix_mismatch_behavior` to `"error"`, routes a Claude Fable 5.1 conversation to Claude Opus 5, and expects a failure. The request succeeds instead; as of 2026-09-03 it was no 400 in `"error"` or in `"drop_block"` mode. Claude Opus 5, like Claude Fable 5, is unable to read `thinking` blocks from Claude Fable 5.1, so the Claude API omits them from the call and charges nothing for the omitted tokens. The blocks remain in the client's `messages`. This direction of model switch is called a downgrade.